An internal engineering-wiki bot takes one question at a time, but a question like "why did we drop the old queue?" can require reading fifteen design documents. That reading would fill the bot's context.

Claude Managed Agents (beta) lets the agent delegate the reading to copies of itself through a `self` roster, a subagent list whose only entry is `{"type": "self"}`. In this case dynamic workflows, whose runs suit work with very many pieces, are disabled, and the `system` prompt carries no sentence about starting a run. In the Python SDK:

```python
agent = client.beta.agents.create(
    name="Wiki assistant",
    model="claude-opus-5-6",
    system="Answer each question yourself. When it needs many documents read, delegate the reading to copies of yourself.",
    multiagent={"type": "multiagent_20261001",
                "subagents": {"type": "enabled", "predefined_agents": [{"type": "self"}]},
                "workflows": {"type": "disabled"}},
)
```

Only a question that spans hundreds of documents keeps workflows on.